A travel company has one itinerary assistant serving all of its customers. For a single trade-show demo, the product manager wants it to follow different instructions. The developer's plan is to edit the shared definition, run the demo, and remember to change it back.

Claude Managed Agents makes that unnecessary. An agent is the persistent definition that carries the model, system prompt and tools, and a session is one run that refers to an existing agent. A session can override any of those three settings by using the `agent_with_overrides` form of its `agent` field.

The override applies to that session only. The demo session gets its special system prompt, while other customers' sessions continue with the stored configuration. An existing agent is still required: in the Anthropic Go SDK, it is created first with `client.Beta.Agents.New`, where `Model`, `System` and `Tools` are set.